A general counsel at a mid-sized manufacturer runs a team of four lawyers. Contracts wait in a queue, confidentiality agreements arrive faster than anyone can read them, and what the team learned on past matters sits in individual heads. She wants one tool aimed at a company's own legal department.

Legal, a plugin listed in the Claude marketplace at claude.com/marketplace/plugins/legal, is made for in-house legal teams. Its listing says that it speeds up contract review, NDA (non-disclosure agreement) triage and compliance workflows. It also helps draft legal briefs, organize precedent research and manage institutional knowledge, which covers her concern about scattered know-how.

To get it, she opens the listing and selects "Add to Claude." The listing states that all outputs should be reviewed by licensed attorneys, so her lawyers still check what the plugin produces.